Enabling fast mode, Claude Platform's premium option for more output tokens per second, takes a different form in each product. With the Messages API, `speed: "fast"` is part of the request itself. With Managed Agents, the same `speed: "fast"` belongs on the agent's model object. Claude in Microsoft Foundry uses neither placement: requests omit `speed`, and the deployment that they are sent to determines the speed.